**`claude_project_tag_key_values_updated` in the Activity Feed**

`claude_project_tag_key_values_updated` is the activity `type` recorded in an organization's Compliance API Activity Feed when a value is added through the Claude Admin API's beta project tag endpoints. Setting or removing tags on a project produces `claude_project_tags_updated` instead. Each request that changes something adds one activity. The exception is a request that returned a `503` error but made its change anyway, which might leave no activity.